To find out whether an Agent Skill holds up, an author supplies a few inputs: test prompts, any files those prompts require, and a description of what a good result looks like. Anthropic's skill-creator takes these and reports the verdict. Each such test confirms that Claude's behavior on a particular prompt matches the author's expectation, and skill-creator calls these tests evals.